**Time and value: two conditions that suspend an attestation**

An attestation on a Security posture control has no effect once its last date arrives, with the cutoff at 00:00 UTC on that date, so the end day itself is not covered. For automatic controls a second condition applies: the check must read the same value that the attestation was saved on, and any period of difference is a period out of effect. Clients of the Claude Compliance API should rely on `state`, because the results carry no end date. The saved date is the attestation activity's `review_date`.